**Where is the key that signs worker tokens kept?**

*I figured it lived in our Kubernetes config, so a database restore of self-hosted Claude Managed Agents wouldn't touch it. We changed it after the backup.*

It lives in the database, in the `store_config` table under the key `worker_token_key`, so a restore brings back the one from backup time. Because you replaced it since then, remove the restored copy before the server starts. Connect to `<database>` as `<role>`, the names from your connection string, and run:

```sql
DELETE FROM store_config WHERE key = 'worker_token_key';
```

With that row gone, the server creates a new signing key when it starts. The deletion is needed only when the key was replaced after the backup was taken.